**Before I mount a project folder into my Claude Code container, which files in the project should I strip out?**

Look for the files that commonly hold secrets, and exclude or sanitize them first. This applies to Claude Code and Agent SDK agents even when the mount is read-only, since reading a file is enough to expose it.

| File | What it can expose |
| - | - |
| `.env`, `.env.local` | API keys, database passwords, secrets |
| `.npmrc`, `.pypirc` | Package registry tokens |
| `*-service-account.json` | GCP service account keys |
| `*.pem`, `*.key` | Private keys |

These are common cases, and home-directory files like `~/.aws/credentials` carry risk too. Copying only the needed source files, or applying `.dockerignore`-style filtering, is worth considering.